**Does the Zoom plugin for Claude have anything on troubleshooting Unity apps?**

Yes. The Zoom plugin in Anthropic's knowledge-work-plugins repository on GitHub, kept under `partner-built/zoom-plugin`, has a guide titled "Unity Common Issues" inside its Video SDK skill, at `skills/video-sdk/unity/troubleshooting/common-issues.md`. The plugin is a Claude plugin for planning, building and debugging Zoom integrations. Its Unity guide is short and covers four problem areas: an API that appears in the native docs but is missing in Unity, issues with join and session events, permission problems in platform builds, and mismatches between what is rendered and the actual state. Each area comes with two things to check or do.